**Q: Spend caps and Claude Code analytics are Enterprise-only, aren't they? We're on Team.**

They aren't limited to Enterprise. Anthropic's August 20, 2025 announcement stated that both the Claude Team plan and the Claude Enterprise plan include three things: granular spend caps, self-serve seat management and Claude Code usage analytics. Spend caps limit spending at the organization and individual user level. Self-serve seat management lets admins purchase and allocate seats and provision users through the admin panel. Claude Code usage analytics report metrics such as lines of code accepted and suggestion accept rate for Anthropic's coding agent. Admins of either plan could also upgrade to premium seats that include Claude Code.